A head of operations at a logistics firm has been asked to bring an AI agent into her whole department, and she does not know which team should go first or how to test it before committing. Anthropic addressed this question on April 29, 2026, in an article titled "Deploying agentic AI across the enterprise with Claude Cowork." Claude Cowork is Anthropic's desktop product that gives non-developers an agent to delegate work to. The article announced a guide that walks through how to deploy Claude Cowork across a business function. That guide covers four things she needs: where to start, how to structure a pilot, common use cases, and best practices for driving adoption at scale. Anthropic says it put the guide together to help teams get the most out of Claude Cowork, and the article links to it.